**Using BioRender from Claude Code**

*I live in Claude Code all day. I expected to begin the BioRender setup there. Where do I actually start?*

Start in Claude, before you touch Claude Code. Connect BioRender there first. For an individual user, that means opening BioRender in the connectors directory, connecting it to Claude and authenticating with a BioRender account.

Next, sign in to Claude Code with the same Claude account. If Claude Code is signed in to a different one, switch accounts with:

```
/login
```

Then restart Claude Code. The matching account matters because Claude Code uses the connector that you set up in Claude. After the restart, run `/mcp` and check that BioRender appears in the claude.ai section of the list.